**Why did the helper agent pause?**

Amara built a research tool on the TypeScript Agent SDK that hands work to subagents. Users complain that a helper sometimes sits idle with no explanation. The cause may be an API error backoff, and the SDK reports it on `tool_progress` messages for the Agent tool that aren't heartbeats.

On those messages, `subagent_type` names the running subagent type, for example `general-purpose`. The `subagent_retry` object is present while that subagent waits out a backoff such as a rate limit or overload, and one message arrives per retry attempt. It holds `agent_id`, `attempt`, `max_retries`, `retry_delay_ms`, `error_status` (a number or `null`) and `error_category`. Both fields require Agent SDK v0.3.214 or later.

```typescript
if (message.type === "tool_progress" && message.subagent_retry) {
  const r = message.subagent_retry;
  console.log(`${message.subagent_type} retrying in ${r.retry_delay_ms} ms (attempt ${r.attempt})`);
}
```